Fallback credit is a beta Messages API feature in which a refusal returns a token that lowers the cost of a retry on another model. On Amazon Bedrock, Amazon Bedrock (bedrock-runtime) and Claude Models on Google Cloud (Google managed), it requires one of two beta headers: `fallback-credit-2026-07-01` or `fallback-credit-2026-06-01`. Either value satisfies the requirement on all three of these platforms.